**Q: After updating Claude Code, the permission mode I knew as "default" is labelled "Manual". My scripts still pass `default`, and I assume that value keeps working. Correct?**

Yes. Claude Code 2.1.200 changed the name of the "default" permission mode to "Manual" across the CLI, the `--help` output, VS Code and JetBrains, but the new value is accepted alongside `default` rather than in place of it. If you prefer to match the new label, you can use either of these forms:

```bash
claude --permission-mode manual
```

```
"defaultMode": "manual"
```

The first is the command-line flag and the second is the configuration key.